**My response stopped at `max_tokens`, I resumed it with Resumable Messages, and `fallbacks` was set. Is the resumed request covered if Claude refuses?**

It isn't. Server-side fallback, the beta feature behind the `server-side-fallback-2026-07-01` header, doesn't run on a request that resumes after `max_tokens`. The same holds for a request that resumes after the server timeout. Your code needs its own handling for a refusal in those two cases.

Where a fallback does run alongside Resumable Messages, don't expect a continuation. The fallback model writes the interrupted text over from its start, so appending its output to the partial text you already hold would repeat material.